While extending a coding agent that sends Claude's earlier reasoning back in later requests, a developer finds a teammate's setting called `block_binding` and needs to know where it goes and what it requires. In the Claude Messages API, `block_binding` is a field inside the `thinking` object, and it is part of the preserved thinking feature.

It is available with two of the four thinking types: `"adaptive"`, where Claude determines whether and how much to think, and `"enabled"`, the deprecated extended thinking that uses a token budget. The `"disabled"` and `"between_tools"` types take no other fields, so `block_binding` has no place there.

The field is in beta, and a request that uses it needs `thinking-binding-controls-2026-08-01`. The developer therefore checks two things: that the agent's `thinking.type` is `"adaptive"` or `"enabled"`, and that the request opts in to that beta.